Clearing an RBAC (role-based access control) Group's Claude Code managed settings through the beta Claude API also takes the group out of `rbac_group_order`. A single DELETE request to `/v1/organizations/claude_code/managed_settings/rbac_groups/{rbac_group_id}`, with the group's ID substituted, does both things. The operation behind that request is Delete RBAC Group Claude Code Managed Settings.